**Our dashboard lumps `invalid_tool_input` and `too_many_requests` together as "tool search broke." Are they really the same sort of problem?**

No, they have different causes. Both are `error_code` values that the Claude API's tool search tool (the server-side tool that finds deferred tools for Claude) reports in the body of an HTTP 200 response.

`invalid_tool_input` concerns the search input itself, which was not valid. With the regex variant, `tool_search_tool_regex_20251119`, typical triggers are a malformed regular expression and a pattern longer than the 200-character limit.

`too_many_requests` concerns volume: the rate limit for tool search operations was exceeded. Splitting the two on your dashboard separates bad patterns from rate limiting.